Claude Fable 5.2 (`claude-fable-5-2`) can read thinking blocks that Claude Opus 5 produced. A conversation that starts on `claude-opus-5` and moves to Claude Fable 5.2 keeps its earlier reasoning. The compatibility is one-way: Claude Opus 5 can't read blocks from Claude Fable 5.2. When a conversation moves in that direction, the API drops those blocks before the model receives them. The request still succeeds, and the dropped blocks aren't billed.